**A countdown that never ticks**

Grace runs coding workshops and wants a pane in Claude Code that shows the minutes and seconds left in an exercise. Her mod, a plugin that draws interface through a `ui.render` hook, computes the remaining time correctly, but the display freezes at the moment the pane opened.

Claude Code doesn't rerun `ui.render` on a timer by itself. Clocks, countdowns and values from outside the session need a scheduled redraw, started with `$.clock.every` in the module's `session.start` hook:

```javascript
on('session.start', async ($, e, next) => {
  $.clock.every(1000, () => $.ui.invalidate('ui.render'))
  return next(e)
})
```

The interval is in milliseconds, so `1000` makes the `ui.render` hook run once a second. If Grace's module already has a `session.start` hook, for example one that loads saved values, she adds the `$.clock.every` line to that hook.